**What a 200 or 401 says about a proxy-held token**

When this command runs in a new session on one of your runners, its status code shows whether Claude Code's self-hosted Agent Proxy is adding a working bearer token:

```bash
curl -sS -o /dev/null -w '%{http_code}\n' https://api.example.com/<path>
```

Here `<path>` is read-only and returns 401 to callers without the token. Seeing 200 means success. If 401 comes back, look at the value stored on the proxy's side, confirm it begins with `Bearer `, and review **Allowed websites** on the custom connector. This request is the session test for a secret reference, the `secret:<id>` pointer saved in claude.ai.